**Q: First time touching the organization side of Anthropic's TypeScript SDK. I've been asked to set up a destination for our telemetry and keep it editable from code. Which methods do I need?**

Look at `client.organization.telemetryDestinations`. In the Anthropic TypeScript SDK it has a method to make a telemetry destination, one to read it back and one to change it, and all three return a `TelemetryDestination`:

```ts
// POST /v1/organizations/telemetry_destinations
await client.organization.telemetryDestinations.create({ ...params });

// GET /v1/organizations/telemetry_destinations/{destination_id}
await client.organization.telemetryDestinations.retrieve(destinationID);

// POST /v1/organizations/telemetry_destinations/{destination_id}
await client.organization.telemetryDestinations.update(destinationID, { ...params });
```

Each has a different argument shape. `create` takes a params object, `retrieve` takes only the destination's ID, and `update` takes the ID followed by a params object. Updating is a POST to the destination's own path.